A backend developer is writing the handler that will receive event messages from Linear, and he needs to know the HTTP method and the keys to parse before he defines his data class. According to the Linear GraphQL API reference in the `linear-api` skill of Anthropic's claude-tag-plugins repository, webhook deliveries are `POST` requests with a JSON body of this form:

```
{ action, type, actor, data, updatedFrom, url, createdAt, organizationId, webhookId, webhookTimestamp }
```

His route therefore accepts `POST` and decodes JSON with ten top-level keys: `action`, `type`, `actor`, `data`, `updatedFrom`, `url`, `createdAt`, `organizationId`, `webhookId` and `webhookTimestamp`. He should also keep the raw body, because the `Linear-Signature` header is computed over it.